**What you build when your own code drives the desktop**

A team that wants full control over how Claude's clicks and keystrokes get executed needs four pieces, built in sequence. First comes a display for Claude to interact with. Next are functions that perform each kind of action, followed by code that pulls the tool calls out of Claude's response and runs them. Last is a loop around those two middle pieces, which sends results back until Claude asks for no more actions. Together the environment, action handlers, tool call processing and agent loop make up an implementation of Claude Platform's computer use tool, `computer_toolset_20260801`.